**Setting Claude Code environment variables without a wrapper script**

Developers sometimes write a launcher script whose only job is to define environment variables and then start Claude Code. That extra script can be avoided. Among the dozens of settings and environment variables that Claude Code supports, the variables can be declared directly in `settings.json`, and the field that holds them is `"env"`. If `settings.json` is checked into git, the team shares those values as well.